**The `Auto mode server` row in `/status`**

`Auto mode server` is a row in the output of Claude Code's `/status` command, added in version 2.1.278 on September 19, 2026. It shows whether the auto mode classifier for the current session runs on the server. The same release made the server-side classifier the default for Claude API and Enterprise users and on Bedrock, Vertex, Foundry and gateways.

```
/status
```